Can an administrator tighten a role policy or adjust the key policy once an Enterprise Frontier Safeguards (EFS) storage stack is running in AWS? No. The roles, their policies, the KMS key policy, the bucket policy and the S3 bucket configuration must not be edited after deploying. Removing a required lifecycle rule or introducing another expiry rule leads to a failure in "Test setup" or in a check that runs later. One change is allowed: choosing how long review files last through the `ReviewExpiryDays` parameter.